Bea, a technical writer, keeps thinking mode on in Claude Code for her harder restructuring jobs. Now and then she has a trivial request, such as fixing one heading, and she would like Claude to skip the thinking step for the moment.

Claude Code 1.0.115 (September 16, 2025) added a shortcut for that case. Typing `/t` in a prompt temporarily disabled thinking mode, the mode in which Claude thinks before responding. Because the effect was temporary, it suited a quick request like Bea's. The same release improved the thinking mode display with enhanced visual effects.

A different control arrived in version 2.0.0 (September 29, 2025): pressing Tab toggled thinking, and that choice was sticky across sessions, unlike the temporary `/t`.